**Checking whether a crawler comes from Anthropic**

A website owner who sees crawler traffic and wonders whether Anthropic sent it can look at the crawler's source IP address. A match with one of the addresses that Anthropic lists indicates that the visitor is an Anthropic crawler. The reference for this check is the IP address list that Anthropic provides for its bots, which are named ClaudeBot, Claude-User and Claude-SearchBot.